`nextCursor` is an optional string in the result of an MCP `resources/list` request, as defined by the Model Context Protocol 2026-07-28 schema. It is an opaque token that represents the pagination position after the last result returned. Its presence means more results may be available, which is a possibility rather than a guarantee. A sample value looks like this:

```json
"nextCursor": "eyJwYWdlIjogM30="
```